A hospitality group on Slack Enterprise Grid runs a separate workspace for each hotel brand. Its administrator wants to trial Claude in a single channel and picks one that all the brands' workspaces share, since it reaches the most people.

That channel can't be the one. In Claude Tag, a channel shared across workspaces in an Enterprise Grid takes its settings from the **Slack** page only, the organization-wide page under **Claude's access > Channels**. Limiting Claude to chosen channels depends on turning off **Respond in all channels** there and giving each chosen channel its own on setting, so a cross-workspace channel can't serve as a chosen channel.

The administrator picks a channel that isn't shared across workspaces instead and turns on **Enable Claude Tag in this channel** at the top of its **General** tab.